Omar runs engineering for a trivia-night startup. His Windows program has to enter a live video room as an automated host, and he needs to tell it which room, what name to appear under and how to prove it may enter.

In the Zoom Video SDK for Windows, those details go into a `ZoomVideoSDKSessionContext`: `sessionName`, `userName` and a JWT `token`. The app then calls `sdk->joinSession(context)`. The partner-built Zoom plugin in anthropics/knowledge-work-plugins gives this example in its guide "SDK Architecture Pattern":

```cpp
ZoomVideoSDKSessionContext context;
context.sessionName = L"my-session";
context.userName = L"Bot";
context.token = L"your-jwt-token";
context.audioOption.connect = false;  // Connect audio in onSessionJoin
sdk->joinSession(context);
```

The guide sets `audioOption.connect` to `false` so that audio is connected later, in the `onSessionJoin` callback of the app's `IZoomVideoSDKDelegate`, where it calls `sdk->getAudioHelper()->startAudio()`.